**Troubleshooting `mcpdo tools/call --load`**

mcpdo is the MCP Inspector client that sends commands to a connection held open by a daemon. These entries cover surprises during a load test on such a connection.

*A `tools/list` hangs while the load test runs.* An mcpdo connection handles one call at a time, and the entire load run counts as one call. A command sent mid-run on the same connection starts when the run ends. Other connections keep working, and so does a `logging/tail` or `resources/subscribe` stream that was already running.

*Ctrl+C left no results.* This is expected. Interrupting stops new calls from starting and cancels those in flight, so the connection is free at once, but the caller has gone and no summary is printed.

*The summary covers less than the requested run.* Look for this marker:

```json
"stoppedEarly": { "reason": "connection_lost" }
```

It means that the connection dropped, and the summary covers what completed. Calls in flight at the drop are counted in `errors` and listed under `errorMessages` as `AbortError: load run stopped: <detail>`. The next command revives the connection as usual. If the reason is `consecutive_errors` instead, the connection stayed up while the server kept failing calls, which stops a run here just as it does in the Inspector CLI.

*The server reports its elicitation requests as cancelled.* An elicitation is a request that the server sends back to the client during a call, expecting an answer. No call can be answered in the middle of a load run, so each such request is cancelled. Open the connection with `connect --elicit off` to keep the server from asking.